**Q: Which error codes should my MCP server use when an autocomplete request fails? I was about to invent my own.**

Use the standard JSON-RPC ones. For `completion/complete`, the Model Context Protocol (MCP) 2026-07-28 specification says servers SHOULD return these codes in the common failure cases:

- `-32601` (method not found) applies when the capability is not supported.
- `-32602` (Invalid params) applies when the prompt name is invalid.
- `-32602` (Invalid params) also applies when required arguments are missing.
- `-32603` (Internal error) applies to internal errors.

A request naming a prompt that is not valid and a request lacking a required argument therefore share one code.